While reading the logs of her team's inbox assistant, an on-call engineer finds the line "Agent did not return structured response" next to the name of a failed rule, and she wants to know what produced it.

The message comes from `callAgent`, the TypeScript helper that the email-agent demo in Anthropic's claude-agent-sdk-demos repository gives to listeners, its event-driven email scripts. The helper asks Claude for structured data through a forced tool named `respond`, then looks for the result in the response:

```typescript
const toolUse = response.content.find((block) => block.type === "tool_use");
if (!toolUse || toolUse.type !== "tool_use") {
  throw new Error("Agent did not return structured response");
}
return toolUse.input as T;
```

The error means that the response contained no `tool_use` block. If the handler doesn't catch it, `ListenersManager.checkEvent` catches and logs it, and the other listeners still run. A handler that needs a fallback can wrap its `context.callAgent` call in try/catch.